`type` appears at two levels in the response of Get effective organization settings in Anthropic's Compliance API. At the top it is `effective_organization_settings`. Inside the `settings` array, each row has `name`, `type` and `value`, and the row's `type` tells you what shape `value` takes. Five row types exist: `boolean`, `integer`, `string_list`, `provisioning_mode` and `data_retention`. A sample row:

```json
{
  "name": "content_redaction_enabled",
  "type": "boolean",
  "value": true
}
```